**Q: How many Claude organizations should we plan for if we offer EFS through both a promptable and a non-promptable offering? I'm guessing three: internal plus one per offering type.**

Two are enough. When offering Enterprise Frontier Safeguards (EFS), serve all of your end customers, meaning your own customers, from an external organization, and keep it separate from the organization you use internally. Promptable and non-promptable offerings can share that external organization, so you don't need one for each type.

Two platforms use a different boundary. On Claude Models on Google Cloud (Google managed), serve end customers from a separate project instead, and on Amazon Bedrock, from a separate account.